Some rows in Lukas's news table have a summary made of nothing but spaces, and he, a QA tester checking a colleague's chatbot notebook, wants to know what happens to them. The March 2024 Claude Cookbook tutorial on RAG with Claude and MongoDB handles blank input in its Python helper `get_embedding`, which turns text into an embedding vector through the VoyageAI client `vo`:

```python
def get_embedding(text: str) -> list[float]:
    if not text.strip():
        print("Attempted to get embedding for empty text.")
        return []
    embedding = vo.embed(text, model="voyage-large-2", input_type="document")
    return embedding.embeddings[0]
```

When `text.strip()` leaves nothing, the function prints "Attempted to get embedding for empty text." and returns an empty list. VoyageAI is never called for that row. Lukas should therefore expect `[]` for empty or whitespace-only text and a list of floats for everything else.